The organization-wide installation on a Slack Enterprise Grid can be removed without deleting Claude Tag session transcripts. Two similar-sounding actions behave differently: disconnecting the Enterprise Grid deletes the transcripts, and uninstalling the Slack app from a workspace deletes them too. Claude Enterprise organizations retrieve Claude Tag transcripts through the Compliance API remote session endpoints, which cannot recover a transcript once its session has been deleted.